The remote session list in the Compliance API, which covers sessions in the cloud, can be filtered to specific users. Doing so takes user IDs, and those come from the List organization users endpoint. Its counterpart for sessions on users' machines, the local session list, offers no user filter at all. When a Claude Enterprise organization lists sessions organization-wide, without a user filter, there is no prerequisite step.